**Q: Our people use Auto mode in Claude Desktop's Code tab through our gateway. Lately it asks for approval on risky actions or refuses them. We set `inferenceGatewayAutoModeServerChecks` to `false` a while back. Related?**

Very likely. Claude Desktop v18.57950.1 (2026-12-08) made a breaking change to Auto mode in Code for third-party (3P) deployments, where Anthropic has ended its built-in check. In that case, Code asks people to approve risky actions or refuses them if either of these holds:

- `inferenceGatewayAutoModeServerChecks` is `false`.
- The provider's check can't pass your gateway.

Fix it in order. First let the provider's check pass your gateway, and then remove the `false`. Removing the value alone leaves the second condition in place if the gateway still blocks the check.